Before his team installs anything new for Claude, engineering manager Tobias writes a short inventory of what the add-on contains and whether any part runs without being asked. This week a developer wants the one that connects their agent to Postman.

The Postman plugin for Claude includes six named components tied to particular kinds of API work: ai-readiness, api-discovery, api-documentation, api-engineer, api-mocking and api-monitoring. Each comes with a "use when" description of the situations it suits, such as finding an API's owner for api-discovery or setting up recurring API checks for api-monitoring. The plugin also includes SessionStart, which is described differently: it runs when a session starts. Tobias's inventory therefore has seven entries, six chosen by the task at hand and one triggered by the start of a session.